Under the `oauth_exchange` credential supplier, a self-hosted Claude Managed Agents server gets a signed assertion from an HTTP callback and can trade it for a short-lived model gateway token. That trade needs two values, neither of which has a default: an OAuth token endpoint and a grant type, for example `urn:ietf:params:oauth:grant-type:jwt-bearer`. The endpoint goes in `inference.credentials.exchange.token_url` (`CMA_INFERENCE__CREDENTIALS__EXCHANGE__TOKEN_URL`), and the grant type goes in `inference.credentials.exchange.grant_type` (`CMA_INFERENCE__CREDENTIALS__EXCHANGE__GRANT_TYPE`).